Installing a Claude Code plugin is what delivers its skills to a user, because the skills ship inside the plugin. An author therefore does not produce a separate ZIP file for each skill. This point appears under the heading "No Packaging Needed" in the skill-development skill of Anthropic's plugin-dev plugin, among its plugin-specific considerations.